**The runner is new, the sessions are old**

After an upgrade weekend, Owen sees that his runners are on the new Claude Code release while the sessions they launch still behave like the old one. A predecessor had set things up so that sessions start a separate copy of Claude Code kept in a tools directory. The runners serve a Claude Code self-hosted environment, in public beta on Team and Enterprise plans.

Sessions normally run the runner's own binary. That changes when the runner uses `--exec-path` or a `command` hook to start a different Claude Code binary: sessions then run that binary's version, whatever version the runner itself is on. Owen finds the copy that the flag or hook points to and updates it. He also adds that step to his checklist, because the separate binary has to be updated each time the runner is updated.